**A gateway that makes Claude Code's system prompt disappear**

The rest of Claude Code's system prompt can be lost at `api.anthropic.com` if a gateway joins the system content together. A merged block that opens with the attribution header is treated entirely as attribution, so the endpoint discards all the content folded into it. Avoiding the loss takes two habits: leave `system` as an array instead of flattening it to one string, and give the attribution block (Claude Code's client name, version and conversation fingerprint) an array entry of its own.